**Describing where a `marketplace.json` comes from**

An administrator who wants to allow certain Claude Code plugin marketplaces lists their locations in `strictKnownMarketplaces`, and one who wants to block them uses `blockedMarketplaces`. Someone adding a marketplace through settings fills in the `source` object under `extraKnownMarketplaces`. A user at the command line passes a string to `claude plugin marketplace add`, and the CLI constructs the object automatically. In every case the object says where Claude Code fetches the `marketplace.json` file from, and it is called a marketplace source.